# Questions and answers: errors while the road trip planner is running

These answers cover the road trip planner, Anthropic's Next.js quickstart on Claude Managed Agents in the `anthropics/claude-quickstarts` repository.

**Why do the stream, chat, or stop button answer 403?**
The browser's cookie names a session that was archived or that the app's planner agent did not create. Reload, and `/api/session` issues a new session. Finding an empty trip after a teardown is expected for a related reason: an archived session cannot take another message.

**What does `credential_host_unreachable_error` mean?**
This `session.error` signals a mismatch. A credential in the vault permits a host that the environment's networking does not allow. Put the vendor host in both `allowed_hosts` lists, the credential's and the environment's.

**The turn ended with no reply after `model_overloaded_error`. What now?**
The API was overloaded and the session used up its retries. Send the message again, or choose another model for the next trip.

**Why did my itinerary skip the reviewer agent?**
With no thread events in the app's rail, either the planner prompt's "skip the review" branch applied to a small question, or the planner's roster is empty. Request a full multi-day itinerary, and inspect the roster with `ant beta:agents retrieve`.

**Where does `agent_field_not_overridable` come from?**
The model picker uses the `agent_with_overrides` selector, which accepts overrides for `model`, `system`, `tools`, `mcp_servers` and `skills` only. Any other key draws this 400. The app triggers it only after an edit to the `sessions.create` call in `src/app/api/session/route.ts`, so remove the extra key there.